**Can I tidy old messages or fire a second summary while one is in flight?**

*My agent on the Claude API trims stale messages now and then. The conversation also grew a lot after I started a background summary, so I'm tempted to launch a fresher one.*

Hold off on both. With background compaction (beta header `compact-2026-09-04`), a summary request runs while the conversation goes on, and three rules cover that interval:

- Keep sending the full history and add each new turn at the end.
- Leave existing messages unedited, which means pausing your trimming.
- Allow only one compaction request at a time. The next can start once the pending one has been swapped into the history or has failed.

A response whose `stop_reason` is anything other than `"compaction"` counts as a failure.